**Adding an abort button for running batches**

*Our internal Ruby admin tool starts Claude API Message Batches, and the team wants a button to call one off. I figured a batch just has to run its course once submitted. Is there an API for this?*

There is. The Ruby SDK cancels a Message Batch with `cancel`, which takes the batch's ID:

```ruby
client.messages.batches.cancel(batch.id)
```

Your button therefore needs the ID that `client.messages.batches.create` returned, so store `batch.id` when the batch starts. Make sure the code that reads results through `results_streaming` handles `:canceled` as well. It's one of the four result types, alongside `:succeeded`, `:errored` and `:expired`, and all of them are Symbols.